**The `.agent-highlight` class in the Zoom plugin's Form Completion Assistant**

`.agent-highlight` is the example CSS class for a support agent's annotations in the Form Completion Assistant use case, part of the partner-built Zoom plugin in Anthropic's knowledge-work-plugins repository. During Zoom Cobrowse SDK assistance, the agent's annotation appears on the customer's screen, highlighting fields and guiding the customer. The class draws a 2px solid `#0e72ed` border and a box-shadow.

```html
<style>
  /* Agent's annotation appears on customer's screen */
  .agent-highlight {
    border: 2px solid #0e72ed;
    box-shadow: 0 0 8px rgba(14, 114, 237, 0.6);
  }
</style>
```